With a brief due soon, a litigator is tempted to skip the setup questions and go straight to drafting. He wonders what an interview could add. In the litigation-legal plugin from Anthropic's anthropics/claude-for-legal repository, the `cold-start-interview` skill exists to capture the practice frame once and store it in the practice profile, a CLAUDE.md file. Every matter intake, every chronology build, every brief draft and every status rollup in the plugin reads from that file, including the brief he wants to write. If the frame isn't captured, the plugin makes weaker triage calls and he has to think from scratch each time. Running `/cold-start-interview` fills the frame a single time so that the downstream work gets sharper.